# How to Publish and Roll Back an Organization Plugin with the Claude API

These steps use the Claude API's beta organization endpoints for Plugins. An organization-owned Plugin holds stored versions, and the one that members receive is called the served version.

**1. Create the Plugin.** Upload the files of the first version. This one call creates both the organization-owned Plugin and its first version.

```
POST /v1/organizations/plugins
```

**2. Release a new version.** Upload the new version's files. The upload becomes the version served to members, unless the Plugin's served version has been pinned.

```
POST /v1/organizations/plugins/{plugin_id}/versions
```

**3. Look up the version you want to return to.** The first call lists the Plugin's versions, newest first. The second retrieves one version, either by its ID or as the Plugin's newest version.

```
GET /v1/organizations/plugins/{plugin_id}/versions
GET /v1/organizations/plugins/{plugin_id}/versions/{version}
```

**4. Switch the served version.** Update Plugin chooses which stored version of an organization-owned Plugin members are served, and rolling back to an earlier version is one use for it.

```
POST /v1/organizations/plugins/{plugin_id}
```

Consider step 4 carefully before running it, because it pins the served version. Once a Plugin is pinned, versions uploaded later through the API are still stored, but they no longer change what members are served. Pinning cannot currently be undone, either through the API or in claude.ai. After a rollback, repeating step 2 adds a version to the list without delivering it to members.